Suppose you asked Claude Code, through an instruction in CLAUDE.md, to run Prettier after each edit, and now and then a file goes unformatted. That gap comes from relying on a prompt: written instructions are usually carried out, though not on every occasion. Closing it means moving the step out of the prompt and into a Claude Code hook, a command bound to a lifecycle event. Hooks are deterministic, so the formatter then fires after every edit.